# Worked example: a family trip changes shape with the Novasol plugin

Novasol is a Claude marketplace plugin for searching holiday homes across Europe, and its listing names one tool, `search-properties`. This hypothetical example follows a parent planning a self-catering holiday and sorts each follow-up request by what the listing says the plugin covers.

The parent has already run a first search in a conversation with Claude. Plans then move, and the parent makes four changes:

1. The family's free week shifts, so the parent changes the dates.
2. Another region looks more appealing, so the parent shifts the destination.
3. Costs need to come down, so the parent tightens the budget.
4. The family thinks of a feature it wants, so the parent adds an amenity.

All four are refinements that the plugin supports on the fly, and according to the listing the results update instantly.

The parent then turns to the rest of the trip, and these requests fall outside the plugin's scope:

| Request | Exclusion in the listing |
|---|---|
| Fly the family to the region | Flights |
| Arrange a car on arrival | Car hire |
| Add a hotel night | Hotels |
| Find a short stay in a city flat | City apartments for short-term urban stays |
| Compare with an all-in-one deal | Package holidays |
| Give average prices for the region | Aggregate price statistics |
| Reserve the home and pay | Any booking or payment action |

The listing gives the boundary behind all seven rows: the plugin covers self-catering holiday rental search only.